An IT analyst at a plant notices that the downtime system stamps an end time on every stop when the shift changes, even when the machine is still broken. He wonders whether a machine that failed at 3 a.m. will look repaired in the morning report.

The morning-plant-pulse skill in Anthropic's Claude for Manufacturing plugin allows for this. Its compute engine, `pulse_compute.py`, builds a `down` line of machines that are down or under repair. It counts last night's final stop as open when the stop's end time can be read and it ran an hour or more on one machine alone, because some systems close every stop at the end of a shift. A separate rule handles far-off end times: a stop whose end is more than a year ahead counts as open even when several machines share it.